An amateur astronomy society runs a Claude agent that searches for comet observations and plots them with Python. On long projects, notes such as which observers' data were rejected vanish when the context window resets. The maintainer wants a fix but worries about disturbing a setup that works.

The memory tool on Claude Platform is orthogonal to other tools: adding it does not change how they behave. It gives Claude somewhere to write facts down and retrieve them later, when a context window reset would otherwise have lost them.

```json
{
  "tools": [
    { "type": "web_search_20260209", "name": "web_search" },
    { "type": "code_execution_20260521", "name": "code_execution" },
    { "type": "memory_20250818", "name": "memory" }
  ]
}
```

Web search and code execution operate as before. That independence is why memory can join any set of tools, whether the agent researches, codes or browses.